**Q: Which ERP systems can Claude for Manufacturing connect to, and is there any difference in how they're set up?**

There are two ERP options, Oracle NetSuite and Infor M3, and a plant connects one of them. Both are set up in Claude's connector settings, but they differ in method and access.

For NetSuite, you enable the Oracle NetSuite connector, which is read and write. The sign-in picks your account, so there is no account ID to enter.

For Infor M3, you add your company's Infor M3 MCP server as a custom connector, using the server address that your Infor administrator gives you. The Claude for Manufacturing plugin only reads from M3.